A product manager reviewing logs for an internal research assistant sees the same pattern again and again. A user names a specific document, Claude asks for that document through a tool, the app fetches it, and only then does the answer begin. He wonders why the model must ask for something the user already pointed to.

It does not have to. With resources in MCP (Model Context Protocol), a server exposes data that the application includes directly in the prompt. The key advantage is efficiency: Claude receives the document content immediately, without making additional tool calls to access the information.

The change for his team is to expose the documents as resources, have the MCP client read the one the user mentions, and insert the returned content into the prompt before sending it to Claude.